# Troubleshooting: skills and plugins in a local Claude Desktop session

These entries apply to local sessions in the Code tab of the Claude Desktop app.

**Claude didn't use the skill I expected.**
Claude loads skills automatically when it finds them relevant, but you don't have to wait for that. Invoke the skill yourself by typing `/` in the prompt box. To see what is on offer, click **+** and open **Slash commands**.

**A plugin from my organization works in the CLI but is missing in Desktop.**
Centrally managed plugins are normally available in local sessions exactly as in the Claude Code CLI. The exception is the group of plugins that the desktop app withholds under `disableSideloadFlags`. Find out whether your organization sets it.

**I need to turn a plugin off, turn it back on, or remove it.**
If the **+** menu has a **Plugins** entry, select **Plugins > Manage plugins**, which handles enabling, disabling, and uninstalling. Clicking **Customize** or **Plugins** in the sidebar also works in a local session.

**I was told to add a plugin, but I don't use the terminal.**
No terminal is needed, because the desktop app can install plugins itself. A plugin is a reusable package for Claude Code, and it can bring more than skills: agents, hooks, MCP servers, and LSP configurations can all arrive in one.